**Q: Claude Code is showing an [ACTION REQUIRED] notice about terms and privacy. How do I clear it?**

Do what the message names: either run `claude` or open the link it gives. Claude Code shows this notice in two wordings:

```
[ACTION REQUIRED] We've updated our Consumer Terms and Privacy Policy
[ACTION REQUIRED] An update to our Consumer Terms and Privacy Policy has taken effect
```

Read the full text before acting, because it tells you which of the two steps applies. If it asks you to run the command, enter this in your terminal:

```
claude
```

Check also whether the message names an account. When it does, sign in to claude.ai as that specific account, which matters if you have more than one.